**An alert at $400 USD of a $500 USD limit**

A customer who allows an app $500 USD a month is emailed at $400 USD, the 80 percent mark, and again at $500 USD. Anthropic addresses both messages to Admin and Billing members, without guaranteeing delivery. No alerts come with the smallest setting, $0 USD, under which all of the app's requests billed to that customer are refused. Amounts are whole dollars in the Console, with no practical upper bound after the app goes live. This setting is the spend cap in Claude Platform's Linked billing beta.